Claude Science runs locally as a daemon, a background process on a host machine. Because of this, the foundation phase of a rollout is about placing it next to the right data and compute rather than standing up cloud tenancy. Anthropic's adoption roadmap says that for most research organizations the work comes down to two things: deciding where the daemon will be hosted, and confirming that scientists can reach that host from their browser.